**Honest question from a hobbyist: does Anthropic actually want outsiders telling it about vulnerabilities, or will I just be a nuisance?**

Anthropic welcomes these reports. The company states that the security of its systems and user data is its top priority, and that it appreciates the work of security researchers who act in good faith in identifying and reporting potential vulnerabilities.

To report one, review Anthropic's Responsible Disclosure Policy, particularly its section called "How to Submit a Report." Should your finding turn out to be a model safety issue in Claude, like a jailbreak, prompt injection or harmful output, use Anthropic's Model Safety Disclosure Program on HackerOne for it.